**Q: I'm new to Claude Code and I keep losing track of which sessions are still going and which are waiting on me. Is there one place to see them? And can I make Claude keep going until a job is actually finished?**

A: Claude Code 2.1.139 added a feature for each. Agent view, released as a Research Preview, is a single list of every Claude Code session, whether it is running, blocked on you, or done. Start it with:

```bash
claude agents
```

For the second need, use the `/goal` command from the same release. You set a completion condition, and Claude keeps working across turns until that condition is met. `/goal` works in interactive mode, with `-p`, and in Remote Control. An overlay panel shows live elapsed time, turns and tokens.